**Why allow 1024 tokens for a single letter?**

A limit of `1024` looks large for a reply such as `C`, but on `claude-opus-5-6` the visible letter isn't all that gets counted. With no prefill (no developer-written final `assistant` message), the Messages API request relies on a system prompt that sends the working-out into Claude's thinking and keeps the reply to a plain-text letter. Those thinking tokens draw on the same allowance, so the example doesn't set it to `1`. The allowance is `max_tokens`, called `MaxTokens` in C# and Go and `maxTokens` in Java and PHP. The relevant request fields:

```json
{
  "max_tokens": 1024,
  "system": "Answer with only the letter of the correct option. Work it out in your thinking first. The reply is plain text with no Markdown and holds nothing but the answer."
}
```